Three keys make up the final entry of the `tools` list in Anthropic's Python program for async tools, the Claude Messages API feature for running slow tools in the background. That entry has no description and no input schema. It carries a type, a name and a `max_wait_seconds` value, which the program sets to 600. This is the wait tool, named `wait`, and its type string is `wait_20261101`.

```python
MAX_WAIT_SECONDS = 600

tools = [
    {
        "name": "list_packages",
        "description": "List the packages in the repository.",
        "input_schema": {"type": "object", "properties": {}},
    },
    {"type": "wait_20261101", "name": "wait", "max_wait_seconds": MAX_WAIT_SECONDS},
]
```